Warehouse staff at a toy distributor get packing instructions that a PHP service drafts with Claude. The developer wants one trace that shows the Claude request as part of the packing step, and has been pasting order numbers into log lines to tie the two together.

Claude API spans link to an application's OpenTelemetry trace when the Anthropic PHP SDK call is made while one of the application's spans is active. A span is a timed unit of work. The result has three levels: the application span contains the SDK span, which contains the API span.

```php
$span = $tracer->spanBuilder('draft_packing_notes')->startSpan();
$scope = $span->activate();

try {
    $message = $client->messages->create(
        maxTokens: 1024,
        messages: [['role' => 'user', 'content' => 'Write packing notes for a kite']],
        model: 'claude-opus-5-6',
    );
} finally {
    $scope->detach();
    $span->end();
}
```

Here `draft_packing_notes` is the outermost of the three.